# How to repair a federal fetch that returns 404

This procedure applies to the fraud-detection skill in the healthcare plugin of anthropics/healthcare, where `scripts/fetch-reference.js` downloads federal CMS reference files. The skill's `REFERENCE-DATA.md` exists for cases in which that script fails, a dataset moves, or a table is not yet wired. It attributes a 404 to a shifted filename pattern, something NCCI, PFS and AOC files go through every few quarters.

**1. Identify the failing file.** These zip downloads have names built from a quarter, version or date:

- NCCI Procedure-to-Procedure edits (`ptp`, `ptp_medicaid`; detector D2; quarterly). The `v###` version must be re-probed each quarter, and the data spans files f1 to f4:
  `cms.gov/files/zip/medicare-ncci-{q}-practitioner-ptp-edits-ccipra-v###r0-f{1-4}.zip`
- NCCI Medically Unlikely Edits (`mue`, `mue_medicaid`; detectors D1 and D11; quarterly):
  `cms.gov/files/zip/medicare-ncci-{q}-practitioner-services-mue-table.zip`
- Add-on code to primary code pairs (`aoc`; detector D3; quarterly). The name ends in a date, and the fixed-width contents need preprocessing:
  `cms.gov/files/zip/add-code-edits-medicare-effective-MMDDYYYY.zip`
- The Physician Fee Schedule (PFS) RVU file (`pfs`), used for exposure dollars. Its suffix cannot be predicted, so the PFS RVU page has to be re-probed:
  `cms.gov/files/zip/rvu{yy}{q}-updated-MM-DD-YYYY.zip`

**2. Find the current filename.** Search `data.cms.gov` or the dataset's landing page, such as `cms.gov/medicare/coding-billing/…` or `cms.gov/medicare/payment/fee-schedules/physician`.

**3. Bump the URL template.** Edit the entry in `SOURCES`, the definition in `scripts/fetch-reference.js` that holds the full ingest spec for every dataset.

**4. Leave `ingest` alone unless the file shape changed too.** A new filename by itself calls only for a new URL. Notes on each dataset's CSV quirks are in `scripts/CLAUDE.md`.